**The guided demo in the Agent SDK workshop**

The guided demo (`01-guided-demo`) is an exercise in Anthropic's `anthropics/agent-sdk-workshop` repository, and its code is written in Python. It gives one agent one task, preparing a company briefing, and has the learner run that agent four times. Between runs the learner flips a single switch. The agent gets progressively better at the briefing as the runs move from a plain chat baseline through tools, sub-agents and memory.